**The sample `user.deleted` payload for Zoom WebSockets is much thinner than the `user.created` one, isn't it?**

Yes. In the WebSockets event reference of the Zoom plugin (partner-built, for Claude, in Anthropic's knowledge-work-plugins repository), the example `user.created` object has six fields: `id`, `first_name`, `last_name`, `email`, `type` and `created_at`. The example `user.deleted` object has just two, `id` and `email`:

```json
{
  "event": "user.deleted",
  "payload": {
    "account_id": "abcD3ojkdbjfg",
    "object": {
      "id": "user789",
      "email": "jane.smith@example.com"
    }
  }
}
```

Both samples include `id` and `email`, so those are the values you can match between the two. The names, `type` and `created_at` show up only in the creation sample.